Adaptive thinking is the mode in which the model determines when and how much to think, and it is the only thinking mode that Claude Sonnet 5.6 accepts. A Messages API request selects it by sending `thinking: {"type": "adaptive"}` or by leaving out `thinking` entirely. In the C# and Go SDKs, that field is named `Thinking`. Claude Sonnet 5.6 doesn't allow thinking to be turned off, and it doesn't allow a thinking budget.